**Advanced file analysis is switched on, but one member doesn't have it**

*We enabled advanced file analysis for Chat in Claude for Government. One person is on Claude Desktop 1.13576.0, which I know shipped with the feature, yet it's off for her. What's going on?*

She needs to update the app. A breaking change in Claude for Government release 2026.09.02.1 made the "Advanced file analysis in Chat" setting, found under Config > Product availability, apply only on Claude Desktop 1.14271.0 or later. Version 1.13576.0 is the only earlier version that has the feature, and on it the feature stays off until the app is updated. Moving her to 1.14271.0 or later lets the setting apply.